A fish farm's sensor-export assistant began in TypeScript and is moving to Go so that it can live beside the other on-site services. The TypeScript version gave Claude shell access with a short object literal, and the developer needs the Go counterpart.

Both declare the Claude API bash tool. TypeScript, along with Python, Ruby and cURL, passes a plain object:

```json
{"type": "bash_20250124", "name": "bash"}
```

The Go SDK wraps a typed parameter in a union instead:

```go
anthropic.ToolUnionParam{OfBashTool20250124: &anthropic.ToolBash20250124Param{}}
```

The field is `OfBashTool20250124`, while the struct is `ToolBash20250124Param`, so the word order differs between the two. Neither form includes an `input_schema`, which is built into the model. The execution side has to be ported too: the tool is client-executed, so the Go service maintains the shell session and runs the untrusted commands in an isolated environment.